`client.Messages.New`, the non-beta method of the Anthropic Go SDK, supports both Agent Skills and container reuse. Its `anthropic.MessageNewParams` struct has a `Container` union with two variants: `OfContainers`, which loads skills, and `OfString`, which passes back a container id when no skills are in use. Neither variant is beta, so `client.Beta.Messages.New` is not required for these features.

```go
response, err := client.Messages.New(ctx, anthropic.MessageNewParams{
    Model:     "claude-opus-5-6",
    MaxTokens: 16000,
    Container: anthropic.MessageCreateParamsContainerUnion{
        OfContainers: &anthropic.ContainerParams{Skills: skills},
    },
    Tools: []anthropic.ToolUnionParam{
        {OfCodeExecutionTool20260521: &anthropic.CodeExecutionTool20260521Param{}},
    },
    Messages: messages,
})
```